**Draft a support case** is an option that can appear under an answer in Ask Claude, the administrators' question panel in the Claude for Government admin portal. Clicking it has Claude write a case for Anthropic support. Ask Claude doesn't send the draft. The administrator sends it by clicking **Copy and open Support** and pasting the text into Anthropic's support chat. That chat is outside the Claude for Government FedRAMP High boundary.